**`TimeoutError` on a pending programmatic tool call**

`TimeoutError` is raised inside Claude's code when a programmatic tool call has waited about 4 minutes for the client's result. A programmatic call is one that Claude's script makes from a code execution container on the Claude API (version `code_execution_20260120` or later). The time starts when the code makes the call, before the paused response reaches you. The `expires_at` timestamp on the paused response falls after the call times out, so it isn't your deadline.